Halfway through speeding up a travel-itinerary agent on the Claude API, a developer realizes the project has no test set for judging whether faster answers are still good answers. She assumes she must abandon the speed work and start over somewhere else.

The `latency-optimize` workflow in the claude-api skill, started with `/claude-api latency-optimize`, can hand work over to four related workflows: `build-eval`, `prompt-audit`, `hillclimb` and `preserved-thinking-migration`. Her gap matters because `latency-optimize` calls no change a win until the project's eval shows quality held and a measurement shows the wait fell. Without an eval, changes remain proposals and timings are labeled "quality not checked". A handover does not carry approvals with it: saying yes to one of these related workflows only starts it, and each of its sign-offs and billed runs needs a separate yes.